System and developer message hoisting is how Anthropic's OpenAI SDK compatibility layer for the Claude API handles the `system` and `developer` roles. The layer takes every message with either role, joins them with a single newline (`\n`) between each, and passes the complete string as the top-level `system` field, ahead of every message. The `content` field of both roles is fully supported but hoisted, and their `name` field is ignored. The OpenAI API, by contrast, allows these prompts throughout a chat conversation.